**Do I have to watch while Claude browses?**

*Once Claude Desktop starts working through websites in its own browser, am I stuck at my desk until it finishes? I'd like to go get lunch and maybe nudge it along the way.*

You don't have to sit there. While Claude works in the built-in browser, you can follow along in the side panel next to your conversation, or turn to something else entirely. You can also keep steering the task from the web or from your phone, as long as Claude Desktop stays open and online on your computer.

The side panel has a second use: links that you select in the conversation open there too.